**Remove Slack Channel does not keep Claude out**

Remove Slack Channel, the beta Claude API endpoint `DELETE /v1/organizations/claude_tag/slack_channels/{id}`, is not a way to block Claude from a Slack channel. A removal deletes the channel's stored Claude Tag settings, and the channel's own `enabled: false` is one of them. With that setting gone, the channel inherits again. The next time Claude uses the channel, it can be set up anew, and it then has a new identifier.